A team building a code review bot has a test runner that takes several minutes. Claude was already told that the tests had started, and now the developer needs to hand over the outcome.

Async tools on the Claude API cover this. The application first answers a custom tool call with `"status": "running"`, then delivers a late result: a `tool_result` block in the next `user` message that reuses the earlier call's `tool_use_id`. A final result needs no `status`. In this message, `toolu_02` is Claude's call to the wait tool (`wait_20261101`), which lets Claude pause for results, and `toolu_01` is the test run:

```json
{
  "role": "user",
  "content": [
    { "type": "tool_result", "tool_use_id": "toolu_02", "content": "A result arrived." },
    {
      "type": "tool_result",
      "tool_use_id": "toolu_01",
      "content": "227 passed, 1 failed: test_login"
    }
  ]
}
```

The conversation needs a model that supports async tools and the wait tool declared in `tools`.